Picking the best figure each setup ever scored would make a library catalog search assistant on the Claude API look very fast, and its developer senses that this is the wrong basis for a decision. A measured latency search, a staged comparison of speed changes on an eval, reports the numbers from a final re-run. That is a fresh full pass containing the baseline (the current setup), each result (a chosen fastest setup) and up to two configurations tied with it, run on the set-aside tasks where there are any. A result can fail here by missing the quality bar or breaking the limit on the second wait, a further delay measure being capped. The next in its tied set, or the next eligible configuration, then takes its place and is re-run itself.